**I turned on prompt caching for our Claude app last month and want to see whether the caching rate is actually trending up. Do I need to build my own graph?**

You can start in the Console. On September 5, 2025, Anthropic added rate limit charts to the Console's Usage page. Despite the name, the charts were built to track two things over time: your API rate limit usage and your caching rates. That gives you a view of how your caching rate has moved since you enabled it, next to how much of your rate limits your traffic consumes.

One naming note: the Anthropic Console was renamed the Claude Console on September 16, 2025, with its new address at platform.claude.com. The Usage page of that Console is where the charts were launched.